An OSS Scanner report is what Anthropic's opt-in scanning service for open-source projects delivers about a vulnerability. As Anthropic described it on Oct 8, 2026, every report brings a self-contained reproducer and an explanation of the vulnerability. A third item, a candidate patch, is conditional: it is included when there is one, so a report does not always come with a proposed fix.